`test-fixtures/corpus/releases-feed.md` is a test fixture in Anthropic's On-Call Kit repository on GitHub (anthropics/oncall-kit). Its heading reads "#releases feed (FICTIONAL — test fixture, excerpt)". The file imitates part of a #releases channel and holds seven timestamped entries: three merge-coordinator deploys, one release, one config change, one node image bump and one forward-fix. Two of the lines look like this:

```
[2026-05-16 21:55] deploy: merge-coordinator v2.31 → prod
[2026-06-17 23:30] node image bump: gpu-pool → v2026.06c
```

All entries are sample data, and none of them records a real event.